A two-person engineering team at a telehealth company runs Claude's coding agent with a key from their developer account, not with a company sign-in. They have accepted Anthropic's Business Associate Agreement (BAA), and they heard that a configuration applied by the Primary Owner brings the tool under it.

Their setup is Claude Code with a Claude Console API key, and it has just one path to eligibility. It is eligible under the BAA only with zero data retention (ZDR) enabled, and ZDR is for qualified accounts. The HIPAA configuration they heard about is a route for Claude Code in the terminal via Claude Enterprise sign-in and for the Code tab of Claude Desktop. The team should confirm that ZDR is enabled for their account before counting this usage as covered. Without ZDR, it falls outside the agreement.